`permission_policy`, when set to `{"type": "auto"}` on a Claude Managed Agents toolset, means that a tool call can halt until the developer approves it. The application sends its answer from the loop that streams the session's events. Two rules govern that answer. A run that no person is watching gets `deny`, and the loop must never send `allow` to every paused call. In Python the setting looks like this:

```python
{
    "type": "agent_toolset_20260401",
    "default_config": {"enabled": True, "permission_policy": {"type": "auto"}},
}
```